`GenerateSchema[T any]()` is a generic helper, written in application code, that derives a Claude tool's input schema for the Anthropic Go SDK. It relies on the `github.com/invopop/jsonschema` package: it reflects on a zero value of `T` and copies `schema.Properties` and `schema.Required` into an `anthropic.ToolInputSchemaParam`. Fields of `T` carry tags such as `json:"location" jsonschema_description:"The location to look up."`.

```go
func GenerateSchema[T any]() anthropic.ToolInputSchemaParam {
	reflector := jsonschema.Reflector{
		AllowAdditionalProperties: false,
		DoNotReference:            true,
	}
	var v T

	schema := reflector.Reflect(v)

	return anthropic.ToolInputSchemaParam{
		Properties: schema.Properties,
		Required:   schema.Required,
	}
}
```